Finding the name of your server's Deployment is a preparatory step in a Kubernetes rollback of self-hosted Claude Managed Agents, and a label selector does it:

```bash
kubectl -n cma-server get deployment -l anthropic.com/role=server -o jsonpath='{.items[*].metadata.name}'
```

A blank result is the cue to check which cluster `kubectl` is pointing to. Dispatcher and sandbox pods are selected the same way, with the values `dispatcher` and `sandbox`, because all three component types carry the `anthropic.com/role` label.